Partial output from a Claude API refusal, meaning whatever text was produced before a safety classifier declined, should be discarded. In its place the app shows the `explanation` from `stop_details` or a message it wrote itself, which is also useful since `explanation` can be `null`. Apps that stream have an additional case to handle: a streaming refusal can arrive once some text is already on the user's screen.